Services, caching, WAF (web application firewall), TLS, DDoS, purging and API usage on the Fastly edge cloud platform are all handled by a single skill for coding agents. Fastly includes it among the six skills of its Claude marketplace plugin, the Fastly Agent Toolkit, where it is the Fastly platform knowledge skill.